**"Give AI the context and goals it needs"**

"Give AI the context and goals it needs" is a part of the Claude Academy course AI Fluency for Scientists (beta). Its premise is that AIs tend to give generic answers unless they have context about your work. It shows what an AI needs to know to be helpful and how to make that context persist between sessions. Learners end up with an AI that already knows their research, methods and goals, plus five experiments to try with it.